**What plan mode in Claude Code produces**

Plan mode in Claude Code, Anthropic's coding agent, makes the agent analyze the code and return a numbered plan before it edits anything. The plan lists every file Claude Code will modify and states the change in each one. The developer then has two options: approve the plan as it stands, or amend it with an instruction such as "don't touch the logout route." No files are edited until the developer gives approval.